A chief technology officer is asked by her board how much of a company's programming work an assistant can realistically take on once teams adopt it. She wants a reported number with a named speaker.

Anthropic's case study on Windsurf, an AI coding platform powered by Claude, includes one. Jeff Wang of Windsurf said: "In companies that install Windsurf, nearly half of all new committed code is written by our AI." The scope of the statement matters when she repeats it. It covers companies that install Windsurf. It refers to new committed code, meaning code newly saved into a project's history. The share is "nearly half," and it is Wang's claim on Windsurf's behalf. The case study summarizes the same result as helping companies use AI to write nearly half of their code.